A design studio works entirely on Apple Silicon Macs, and its one developer, Luca, wants to distribute a Claude-powered asset-renaming tool as a standalone program compiled with `bun build --compile`. He needs the entry file to find Claude Code once it is compiled.

The TypeScript Agent SDK can't resolve its bundled binary inside a compiled executable, so the program has to embed the binary and extract it. This is the full pattern for macOS on Apple Silicon:

```typescript
import binPath from "@anthropic-ai/claude-agent-sdk-darwin-arm64/claude" with { type: "file" };
import { extractFromBunfs } from "@anthropic-ai/claude-agent-sdk/extract";
import { query } from "@anthropic-ai/claude-agent-sdk";

const cliPath = extractFromBunfs(binPath);

for await (const message of query({
  prompt: "Hello",
  options: { pathToClaudeCodeExecutable: cliPath },
})) {
  console.log(message);
}
```

The first import embeds the `darwin-arm64` binary as a file asset. `extractFromBunfs()` returns a real path for it, and `pathToClaudeCodeExecutable` hands that path to `query()`. Luca swaps `"Hello"` for his own prompt.